Legacy system analysis is one of the uses of Claude Code that Anthropic lists for code modernization. Anthropic says teams use Claude Code to generate dependency graphs, which show which parts of a codebase rely on which others, and to identify dead code, meaning code that is no longer used. Teams also prioritize refactoring with it, based on code complexity metrics and business impact.